**Prompt review: a coding and slides assistant moving to Claude Opus 4.6**

A team submitted these prompt fragments for an assistant on the Claude API that edits code through tools and builds slide decks:

```text
System: CRITICAL: You MUST use this tool when...
User (code task): Can you suggest some changes to improve this function?
User (slides task): Make slides about [topic].
```

**Comment on the system line.** This emphasis was written to make an older model call the tool more often. Claude Opus 4.6, like Claude Opus 4.5, is more responsive to system prompts than previous models, so the line might now make it overtrigger, calling the tool more than intended. Soften it to "Use this tool when...".

**Comment on the code task.** The team wants edits applied, yet the message asks for suggestions. Claude Opus 4.6 is among the models trained for precise instruction following, and it may answer with advice alone. State the action, as in "Change this function to improve its performance." or "Make these edits to the authentication flow." To make acting the norm, add a `<default_to_action>` block to the system prompt. It should direct Claude to implement changes, proceed with the most useful likely action when intent is unclear, discover missing details through tools, and work out whether a file edit or read is wanted.

**Comment on the slides task.** Claude's latest models, including Claude Opus 4.6, usually produce usable presentations, animations and visual documents on the first attempt. For best results, name the design qualities:

```text
Create a professional presentation on [topic]. Include thoughtful design elements,
visual hierarchy, and engaging animations where appropriate.
```